A graduate student in economics has been sending a report to Claude one page at a time, repeating her instructions in every request and stitching the partial answers together afterward. She would prefer one request per report.

The Claude Cookbook recipe "Using Haiku as a sub-agent" (March 13, 2024) does that with the Claude API in Python. All pages of a PDF travel to Claude Haiku 5.5 in a single user message whose `content` is a list of blocks. The page images come first and the written instructions come last:

```python
messages = [{
    "role": "user",
    "content": [
        *[{"type": "image",
           "source": {"type": "base64", "media_type": "image/png", "data": png}}
          for png in base64_encoded_pngs],
        {"type": "text", "text": haiku_prompt},
    ],
}]
```

`base64_encoded_pngs` is the list of encoded page images, and `haiku_prompt` is the extraction prompt. The `*` unpacks the image blocks into the list, so her instructions appear once, after the final page.